Most tickets at a car-rental company are short and direct, but the developer building a router on the Claude API with `claude-haiku-5-5` worries about the odd ones. Some renters hint instead of asking, some vent, and some list four problems at once.

These match the edge cases where a Claude ticket classifier might misclassify: implicit requests, dissatisfied customers whose emotion can overshadow the problem, and multiple issues in one interaction. For each, consider putting explicit instructions or examples in the prompt that show how to handle it:

- For implicit requests, give real customer examples with the underlying intent (the ticket's category).
- For emotion, say when to prioritize sentiment and when not to.
- For multiple issues, clarify how intents are prioritized.

Other edge cases might be unique to the business. The developer can look for rental-specific ones in past tickets and cover them the same way.